An example token request for Claude API Workload Identity Federation posts four fields to Okta's `/v1/token` endpoint: `grant_type` set to `client_credentials`, `scope` set to `anthropic.access`, a `client_assertion_type`, and a signed `client_assertion`. Getting that request to work might mean turning off one setting on the Okta service application, namely its Demonstrating Proof of Possession (DPoP) requirement. Whatever is changed for the example, the configuration used in production has to satisfy your organization's security requirements.